**`billing_policy` on the Claude API: is an extra header needed?**

*Some of my requests include it, most don't.*

Yes, for the ones that include it. Linked billing, the feature that lets your app bill requests to a customer's linked organization, is in beta on the Claude API, and its beta header value is:

```
user-profiles-billing-2026-10-01
```

The requirement follows the field. A request that sends `billing_policy` needs the header, and a request that leaves `billing_policy` out doesn't. In your case, attach the header in the code path that sets `billing_policy`, and the remaining requests can go out without it.